**Two pipelines, one instruction for the finder**

Consider two review setups on Claude Sonnet 5. One passes findings to a separate stage that verifies, deduplicates or ranks them; the other has nothing after the first call. The first should tell the model in explicit terms that, at the finding stage, it is responsible for coverage and should not filter. The second can still use the report-everything prompt, although that prompt mentions a verification step. Behind the advice is a practice that often helps: taking confidence filtering out of the finding step.